**Code review: a `marketplace.json` for a Claude organization marketplace**

The pull request under review sets up a private github.com repository as a synced plugin marketplace for a Claude Team plan organization.

**1. The marketplace name is reserved.** `agent-skills` can't be used, nor can `life-sciences`, `anthropic-plugins`, `anthropic-marketplace`, `claude-plugins-official`, `claude-code-plugins`, or `claude-code-marketplace`. Avoid lookalikes, because names impersonating official Anthropic marketplaces are blocked.

**2. One entry points at a contractor's private repository.** A `github`, `url`, or `git-subdir` source outside the connected repository is external, and sync fetches private ones in three cases only:

- a github.com repository that shares the marketplace repository's owner
- a repository on your GitHub Enterprise host with your GitHub Enterprise App installed on it
- a `url` or `git-subdir` source on the marketplace repository's GitLab host (on gitlab.com, also under the same top-level group or user namespace)

The contractor's repository fits none. A marketplace on a personal GitHub account, added on or after December 10, 2026, faces a tighter rule: a private github.com source must also be in the marketplace repository itself, or the plugin is skipped.

Move the plugin folder into this repository, make the source a relative path, then push and re-sync:

```json
"source": "./plugins/my-plugin"
```

The same fix resolves "External plugin source type is not supported. Supported types: git-subdir, github, url". Alternatively, upload the plugin through Organization settings > Plugins & skills > "Add" > "Upload a plugin" > "Add to an existing marketplace."

**3. Plan for removal.** Deleting an entry and syncing removes a plugin, unless it is the marketplace's only plugin, in which case the sync removes nothing.